**Wanting citations from a stored research paper**

A developer who uploaded a research paper to the Claude Files API, as a PDF or a text file, may want citations enabled when Claude answers from it. That setting is made in the Messages API request, on the `document` block that references the paper. The same block can also name the paper with a `title` string and describe it with a `context` string, both optional and both written at the top level next to `source`. The field that enables citations is `citations`:

```json
{
  "type": "document",
  "source": {"type": "file", "file_id": "file_011CNha8iCJcU1wXNR6q4V8w"},
  "citations": {"enabled": true}
}
```